**Scripting Claude's setup for team chat**

An IT administrator at a Claude Enterprise organization wants to manage from a Go script how Claude replies in Slack channels and what instructions it has. Leadership also asks him for adoption numbers each month.

The Claude Tag endpoints in the Anthropic Go SDK serve this. Version 2.3.0 (2026-10-23) added them for Claude Enterprise organizations. Version 2.9.0 (2026-11-10) added `reply_mode` to Claude Tag Slack channel settings, and added Claude Tag metrics to the analytics summaries and users reports, which is where his monthly numbers can come from. Version 2.10.0 (2026-11-16) added Update Bundle, which sets a Claude Tag Bundle's instructions, and returned `instructions` on Bundle.

With 2.10.0 or later, his script can read a Bundle's `instructions`, change them with Update Bundle, set `reply_mode` in channel settings, and pull the metrics.